**Q: We never received an eligibility list for Enterprise Frontier Safeguards. Anthropic said our end customers apply straight to them. Did something get lost, and who owns the storage bucket?**

Nothing was lost. When Anthropic tells a platform that its customers apply directly for Enterprise Frontier Safeguards (EFS), the platform doesn't get the eligibility list, and it doesn't mark customers as eligible either. Responsibilities also move to the customer on this path: each customer must hold their own bucket and their own key, and each customer reviews their own Safety Cases. Claude Platform has a separate set of onboarding steps for a customer who applies to Anthropic, so follow those instead of the marking steps.